**We run a second vendor's AI legal drafting service alongside Claude. My reading is that I can't pass CoCounsel Legal results to it, even through an MCP connection. Have I got that right?**

Yes. The Usage Terms on the Claude marketplace page for the Thomson Reuters CoCounsel Legal connector prohibit providing or making Thomson Reuters content available to another "Professional AI Tool." That term means a third-party application or service whose primary purpose is to perform legal, audit, tax, compliance, or accounting research, analysis, drafting, summarization, automation, or similar tasks using artificial intelligence. A third-party service whose primary purpose is AI legal drafting fits that description. The route makes no difference: the ban applies whether you act directly or through any tool, agent, model, or interface, and a model context protocol (MCP) connection is named explicitly.